**Our UI shows Claude's thinking to end users. Will async tools put anything unfamiliar in there?**

Possibly a short reference. On the Claude API, an async call is one that you answer first with `status: "running"` and finish later. The API adds short text to those results, and that text gives each async call a short reference. It can turn up in Claude's thinking or in its responses, so anyone who reads them, your users included, can see it.

The reference is for Claude only. It's a different value from the call's `id`, and your application neither sends it nor parses it: late results go out with the `tool_use_id` of the earlier call. Don't treat the reference as proof that a result is real, and handle late results as untrusted tool output.